To avoid losing work that could still move into Claude, members of the closed Claude Science desktop app need two steps done before IT wipes the app's folders: adding the work at claude.ai/move-claude-science and copying other needed files from the data folder. The order matters because the wipe removes that work. Recovery after the wipe consists of signing in again, if signed out, and re-creating connectors or keys that were deleted or became unreadable.